### Waiting on MCP approval counts as inactivity

A Claude Code cloud session that is held up until you approve a tool call from an MCP connector, or until you sign in to an MCP server, is treated as inactive. In an Anthropic-hosted environment this has consequences, because an inactive session's VM is paused after a while and may afterward be reclaimed. Leaving such an approval or sign-in unanswered can therefore end with the cloud session's environment expiring.